`onMeetingStatusChanged` is the callback that watches the connection mid-meeting in the example Linux Meeting SDK bot of the Zoom plugin (anthropics/knowledge-work-plugins). For `MEETING_STATUS_RECONNECTING` it only logs that the SDK is reconnecting. For `MEETING_STATUS_FAILED` or `MEETING_STATUS_DISCONNECTING` it calls `handleDisconnection`. For `MEETING_STATUS_INMEETING`, if reconnection attempts were made, it resets the counter to 0.

```cpp
void onMeetingStatusChanged(MeetingStatus status, int iResult) {
    switch (status) {
        case MEETING_STATUS_RECONNECTING:
            cout << "[BOT] Connection lost, SDK is reconnecting..." << endl;
            break;

        case MEETING_STATUS_FAILED:
        case MEETING_STATUS_DISCONNECTING:
            handleDisconnection(iResult);
            break;

        case MEETING_STATUS_INMEETING:
            // Reconnection successful
            if (reconnectionAttempt > 0) {
                cout << "[BOT] Reconnected successfully!" << endl;
                reconnectionAttempt = 0;  // Reset counter
            }
            break;
    }
}
```